**Two helpers vanished after a third was added**

An agent delegated to two helpers, an update sent a list with one new helper, and now only the new one remains. Claude Managed Agents (beta) did not append, because a helper list that is sent replaces the one in storage. Other settings survived, since both the stored `multiagent` block and the update had the `multiagent_20261001` type and anything left out of such an update is kept. To end up with three helpers, put all three in the `predefined_agents` list of `subagents` or `workflows`.